**Our catalog tool batches 250 product photos per Claude API call. We might switch it to a model with a 200k-token context window. Will the batches still fit?**

They won't. One Claude API request can include up to 600 images or PDF pages, but for models with a 200k-token context window the ceiling is 100. Your 250 photos are within the higher cap and well over the lower one, so after the switch you would need at least three requests per batch.

Counting items isn't the whole check, either. Request size limits are separate from the token limit, and a request carrying many images or large documents might reach them first.